**RTMS signaling handshake in the Zoom plugin example: what gets signed, and with which key?**

The Zoom plugin's RTMS (Real-Time Media Streams) bot example signs the string `${timestamp}:${sessionKey}`, which is the timestamp and the session key joined by a colon. The `timestamp` is `Date.now()`, and `sessionKey` is the value passed into `connectSignalingSocket`. The algorithm is HMAC-SHA256, the HMAC key is `WEBHOOK_SECRET_TOKEN`, and the result is encoded as a hex digest:

```javascript
const timestamp = Date.now();
const message = `${timestamp}:${sessionKey}`;
const signature = crypto
    .createHmac('sha256', WEBHOOK_SECRET_TOKEN)
    .update(message)
    .digest('hex');
```

The session key is therefore part of the signed message, while the webhook secret token serves as the key.